"Claude organization" and "administrator" are paired terms in Claude Platform OAuth (beta), with meanings that apply only there. The first is an organization account with Anthropic. Your company has one, and each customer that links its organization for billing has one too. The second is a member of such an organization who holds either the Admin role or the Billing role.